**Calling McpOauthValidate over HTTP**

McpOauthValidate acts on exactly one MCP OAuth credential in the Claude Managed Agents API (beta) and validates it. Such a credential is an OAuth secret for MCP authentication, stored in a vault where Anthropic manages it. The call is a `POST`, and the path supplies two identifiers: the ID of the vault first, then the ID of the credential, followed by the segment `mcp_oauth_validate`.

```
POST /v1/vaults/{vault_id}/credentials/{credential_id}/mcp_oauth_validate
```